**IP portfolio check in counterparty diligence**

The IP portfolio item in the ip-legal cease-desist skill's counterparty diligence asks whether the intended recipient holds registered marks, patents or copyrights in adjacent classes. According to the skill, published in Anthropic's claude-for-legal repository, a counterparty with its own portfolio is more likely to understand the posture, to counter-assert, and to file a declaratory-judgment (DJ) action. The skill therefore calls for a quick USPTO TESS / TSDR search on the accused entity and its affiliates.